**The prompt word limit and the 80 percent guideline**

A prompt word limit for the advisor tool (`advisor_20260301`, beta on the Claude API) asks the advisor model, the stronger model that the executor consults, to keep its guidance short. It is a soft constraint that the advisor can exceed, so set the requested number at roughly 80 percent of the real ceiling. An agent framework can prefix the line once and leave it there. The tested form is `(Advisor: please keep your guidance under 80 words. I need a focused starting point, not a comprehensive plan.)`